**`builtinBrowserDefaultDomainPolicy` in Claude Desktop on third-party (3P)**

`builtinBrowserDefaultDomainPolicy` decides which sites Claude can open in the built-in browser of Claude Desktop on third-party (3P). Unset or `allow`, it opens every site except the entries in `builtinBrowserBlockedDomains`:

```json
{
  "builtinBrowserEnabled": true,
  "builtinBrowserBlockedDomains": ["example.com", "*.example.org"]
}
```

Set to `block`, it opens only the entries in `builtinBrowserAllowedDomains`. In version 19.9903.0 and later, a site on the blocked list stays blocked under `block` even when an allowed entry covers it. Under either value, Anthropic's site safety check overrides the allowed list when it blocks a site. The policy and both lists don't apply to `localhost` or other loopback addresses.